A test engineer named Devendra is choosing a way for Claude to operate his team's web app. He assumes that any such tool must photograph the screen and have a model interpret the image, and he worries that this would be slow and would vary from run to run.

Playwright MCP, Microsoft's browser automation plugin in the Claude marketplace, takes a different route. It automates browser interactions through structured accessibility data rather than screenshots. Claude works directly with the page's accessibility tree, a structured description of what is on the page. According to the plugin's marketplace listing, this approach provides fast, lightweight browser automation without requiring vision models, and it makes interactions deterministic and reliable. Taking screenshots is still one of the plugin's capabilities, so Devendra can ask for one, but screenshots are not how Claude drives the page.